**Is the Files API worth setting up for my use case?** *We self-host Claude Managed Agents, and I'd rather not provision storage we won't use.*

Three situations call for it. First, you have images or documents that an agent should read, such as screenshots or reports. Second, you want the agent to operate on files inside its sandbox and hand results back to you. Third, one file gets used across several messages or sessions, and you'd like to skip uploading it each time. If any of these describes your workload, provision the storage: on a self-hosted server the Files API is in preview and stays off until you provide a file store, meaning a bucket or, for single-host servers, a directory.